**Packages needed to follow along with Claude image examples in LlamaIndex**

Before describing images with Claude through LlamaIndex in a Python notebook, the environment has to be prepared. Four of the installs carry the LlamaIndex name: the main package plus three whose names mention Anthropic multi-modal LLMs, Hugging Face embeddings and Qdrant vector stores. The fifth is the plotting library `matplotlib`.

```
%pip install llama-index
%pip install llama-index-multi-modal-llms-anthropic
%pip install llama-index-embeddings-huggingface
%pip install llama-index-vector-stores-qdrant
%pip install matplotlib
```

This is the setup used by the March 2024 Claude Cookbook notebook "Multi-modal", which demonstrates `AnthropicMultiModal`.